**Which parts of an Inference hooks file frame should my logging middleware skip?**

Leave out `actor`, `file_name`, and `content`. Each can hold personal data, so keep all three out of general-purpose logs. `actor` describes who uploaded the file and can include an email address, `file_name` is usually a name the caller chose, and `content` can contain the entire file in base64.

`actor` sits at the top level, while the other two are inside `file`. In Python, with `frame` as the parsed request body:

```python
safe = {k: v for k, v in frame.items() if k != "actor"}
safe["file"] = {
    k: v for k, v in frame["file"].items()
    if k not in ("file_name", "content")
}
```

File frames come from file checks, in beta under Inference hooks for Claude Enterprise organizations.